**Q: I'm logged in to the Google Cloud console. How can I see from here whether our Claude is the Google-run kind or the Anthropic-run kind?**

Check where Claude appears. Model Garden is the area of the Google Cloud console that gives every model a card of its own, and Claude models found there belong to Claude Models on Google Cloud (Google managed), which Google operates. The other service, where Anthropic operates the Claude API, shows up in the console as an option labeled Anthropic managed. The two are set up differently, so follow the instructions for whichever one you find.